When Claude Code runs non-interactively, its opening turn can wait on MCP (Model Context Protocol) servers that have not finished connecting. Release 2.1.274 gave users a way to put a limit on that first-turn wait, including a value of zero, which means no waiting. The limit is set through an environment variable named `CLAUDE_CODE_MCP_STARTUP_WAIT_MS`:

```bash
CLAUDE_CODE_MCP_STARTUP_WAIT_MS=0
```